When a support agent watches a customer's browser live through Zoom co-browsing, some form fields may be sensitive and can be kept out of the agent's view. CSS selectors determine which fields are hidden. This selector-based mechanism is called privacy masking in the Zoom Cobrowse SDK, according to the zoom-cobrowse-sdk reference skill in the partner-built Zoom plugin for Claude.